`group_by[]` selects the dimensions by which Claude Platform's Usage and Cost Analytics API (beta) breaks down results, up to five per request. Any dimension left ungrouped is `null` in the rows. The `/cost` endpoint can additionally split by `cost_type` and `token_type`, and those two don't count among the five. Grouping by `description`, which the legacy cost report offered, no longer exists here. Filters are shared: every one works on both `/usage` and `/cost`.